**Q: Can Claude run inside a company's own data center? I'd always heard that wasn't possible.**

That used to be the case, but Anthropic announced a change at AWS re:Invent. Claude via AWS AI Factories brings Claude models into a customer's own data center, on infrastructure that AWS deploys and operates. Anthropic said this was the first time that AWS and Anthropic were bringing Claude models on premises.

The offering is aimed at organizations whose regulation and sovereignty rules require them to keep their most sensitive data in their own data centers. Anthropic noted that Claude had not been available in those data centers until this announcement.